**Q: `computer_20251124` runs fine for us with Claude Fable 5.2 on Amazon Bedrock. Surely the same tool definition works on the Claude API?**

It doesn't. Claude Fable 5.2 and Claude Mythos 5.2 reject that computer use tool everywhere except Amazon Bedrock, with a 400 `does not support tool types: computer_20251124`. Claude Opus 5.6 and Claude Sonnet 5.6 return the same error, and so does Claude Opus 5.5 on the Claude API.

Replace the definition with the computer toolset:

```json
{"type": "computer_toolset_20260801"}
```

Send it with no beta header, no `name` and no display size. The change goes beyond the definition: your agent loop also has to be updated to handle calls to the toolset's member tools.